Cutting Claude off from an entire host in Claude Tag is more dependable than cutting off part of it, since a partial block can break some tools. The full version is the default: every port, method, and path matches. The rule that does this is a block domain entry in a Claude Tag Bundle. Before relying on it, check which requests domain entries don't cover; Claude's fetch tool opening a page is one. Access to the beta Claude Tag API requires a Claude Enterprise organization.